Plan mode in Claude Code, according to Anthropic's "The AI-native SDLC playbook," moves design review to a point before any code is generated, when changing course still means editing a document. The mode enforces this itself, because Claude cannot edit files until the engineer accepts the plan. The plan and its revisions are logged along with who accepted it. Engineers approve routine changes, while anything the organization classes as higher risk goes to a tech lead or architect.